A research engineer keeps his simulation code on a cloud VM. He prefers a graphical interface, so he has been copying files down to his laptop, editing them with Claude Code Desktop, and copying them back. SSH sessions end that shuffle by running Claude Code on a remote machine from the desktop app. He adds an SSH connection, starts a session from the **Code** tab in Claude Desktop, and picks the remote machine. Claude then runs on that machine, which can be any one he can log in to with `ssh`, such as a dev box or a cloud VM. SSH sessions are best for code that lives remotely, or for tasks that can keep running after he closes his laptop. Running the Claude Code CLI directly on the VM is the alternative.